A florist with a handful of employees has no IT staff and little patience for setup screens. He would like to ask Claude about his team's shifts, but he suspects that linking it to his scheduling account will mean an afternoon of settings and a call to someone technical.

His shop uses Planday, and the Planday integration for Claude, currently in early access, is described as simple to connect. According to its listing in the Claude marketplace, it connects securely through the user's standard Planday login, "with zero configuration required." For the florist, that means signing in with the same Planday login he already uses for the app. Going by the listing's claim, there is nothing for him to configure before he starts asking about scheduling, shifts and absences.